A project manager notices that the AI assistant appears twice in Excel. He installed one copy from the store himself, and IT later loaded another directly. He has been using one for budgets and the other for schedules, hoping to keep the two sets of chats apart, yet both show the same conversations.

Claude for M365 behaves this way when a store install and a sideloaded manifest run at the same time. Office shows two entries, but they share storage and one history. Both are served from `https://pivot.claude.ai`, and the browser storage on his device is keyed to that address, regardless of add-in ID or display name.

The fix is to remove one of the two entries to avoid confusion. A manifest works like a bookmark to that address, so the entry he keeps still opens the same store.